**Where's the record of what an /oc-status run did?**

Once all matters are processed, the `/oc-status` skill from the litigation-legal plugin in Anthropic's claude-for-legal repository writes a run summary into a folder named for the run date:

```
~/.claude/plugins/config/claude-for-legal/litigation-legal/oc-status/[YYYY-MM-DD]/_summary.md
```

The top of that file gives three headline figures: how many matters were processed, how many status-email drafts to outside counsel were created, and whether Gmail drafts were created or skipped, with the reason if skipped. The template lines look like this:

```markdown
**Matters processed:** [N]
**Drafts created:** [N]
**Gmail drafts:** [created / skipped — reason]
```